An airline's crew-rostering tool is moving to Microsoft Foundry because the rest of the company's systems run there. The tool depends on Claude checking several pilots' availability in one reply, and the developer is preparing a fallback that asks one question at a time in case the move removes that ability.

No fallback is needed. Parallel tool use, where a single response contains several `tool_use` blocks (tool requests), is available for all models through the Messages API on Microsoft Foundry. The same holds on Amazon Bedrock, Amazon Bedrock (bedrock-runtime), and Claude Models on Google Cloud (Google managed).

In the Messages API the behavior is on by default, so the request needs no extra setting. The app returns one `tool_result` per request, all in the next user message. Setting `disable_parallel_tool_use: true` inside `tool_choice` turns parallel calls off.